# Questions and answers: refusals and fallbacks on Claude Fable 5.2

These answers cover raw HTTP calls to the Claude Messages API with `claude-fable-5-2`. The `fallbacks` parameter is an opt-in beta feature that hands a declined request to a fallback model within the same call.

**Why does my HTTP error handler never see a refusal?**
A decline by the safety classifiers on Claude Fable 5.2 is not an HTTP error. The status is 200, and the body has `stop_reason: "refusal"`. Parse that field instead of relying on the status code.

**Where does a response show that one model handed over to another?**
The `content` array holds a block of `type: "fallback"` for every model that ran and declined during the turn. Its `from.model` names the model that declined, and its `to.model` names the model that continued.

```bash
echo "$response" | jq -r '.content[] | select(.type == "fallback") | "\(.from.model) declined; \(.to.model) continued"'
```

**That command printed nothing. Did Claude Fable 5.2 serve the turn?**
Not necessarily. Sticky turns, which result from the feature's sticky routing, have no `fallback` block. The dependable check has two parts: `usage.iterations` includes a `fallback_message` entry, and `stop_reason` is not `"refusal"`. This command tests the first part:

```bash
echo "$response" | jq -e '[.usage.iterations[]? | select(.type == "fallback_message")] | length > 0'
```

The second part is needed because the fallback model may refuse as well.

**Can I reuse the same body in a batch or on a cloud platform?**
The Batches API rejects `fallbacks`. Amazon Bedrock, Vertex AI and Microsoft Foundry do not offer it, and the docs do not list it for Claude Platform on AWS.